**I'm new to this. My SSH session warns about a sandbox "set in Setup", but my colleague's warning talks about "your organization's sandbox". Are these different problems?**

The wording differs because of how the device is configured. Claude Desktop shows sandbox status messages in an SSH remote session when the sandbox isn't confirmed on the remote host where Claude Code runs. They usually refer to your organization's sandbox. On a device that uses Claude Desktop's local configuration file, the same messages can name the sandbox `set in Setup` instead. Read the rest of the message to find the cause: the sandbox couldn't start, the operating system has no sandbox, or the policy isn't fully applied.